A knowledge manager at a law firm is choosing how to make old case memos searchable by meaning. She wonders whether Anthropic's preferred embedding provider, Voyage AI, had anything planned specifically for legal text.

The Claude Cookbooks embeddings guide said Voyage was actively developing more advanced and specialized models, and it listed four of them as "coming soon":

- `voyage-finance-2`
- `voyage-law-2`
- `voyage-multilingual-2`
- `voyage-healthcare-2`

`voyage-law-2` is the name that matches her field, but the guide presented it as upcoming and gave no context length, dimension or release date for any of the four. The embedding models it recommended with specifications were the generalist `voyage-2` and the code-optimized `voyage-code-2`. For trial access, or for fine-tuning on a company's own data, the guide gave the address contact@voyageai.com.